**Worked example: an in-memory JWT-SVID on Kubernetes with Idira SWA and the Python SDK**

A team runs a Python service in a Kubernetes pod and authenticates to the Claude API with Workload Identity Federation. Idira Secure Workload Access (SWA) issues the service a JWT-SVID, a short-lived JWT with its SPIFFE ID. The team wants to fetch that token in code, so it uses a token provider, a function that the SDK calls to obtain the JWT-SVID.

First, the application container gets a `hostPath` volume that mounts `/tmp/swa-agent/public` at the same path. The SPIFFE client library is then pointed at the SWA Agent socket:

```bash
export SPIFFE_ENDPOINT_SOCKET="unix:///tmp/swa-agent/public/api.sock"
pip install spiffe
```

The equivalent value on a VM or bare-metal host is `unix:///run/swa-agent/api.sock`.

Next, the team sets the four ID variables that the code reads and builds the client:

```python
import os
import anthropic
from anthropic import WorkloadIdentityCredentials
from spiffe import JwtSource

jwt_source = JwtSource()


def fetch_jwt_svid() -> str:
    return jwt_source.fetch_svid(audience={"https://api.anthropic.com"}).token


client = anthropic.Anthropic(
    credentials=WorkloadIdentityCredentials(
        identity_token_provider=fetch_jwt_svid,
        federation_rule_id=os.environ["ANTHROPIC_FEDERATION_RULE_ID"],
        organization_id=os.environ["ANTHROPIC_ORGANIZATION_ID"],
        service_account_id=os.environ["ANTHROPIC_SERVICE_ACCOUNT_ID"],
        workspace_id=os.environ.get("ANTHROPIC_WORKSPACE_ID"),
    ),
)
```

`JwtSource()` connects to the socket named in `SPIFFE_ENDPOINT_SOCKET`. The braces around the URL are there because `audience` is a set of strings. That set holds one entry on purpose. A JWT-SVID that also named another service's audience could be presented to Anthropic by that service. A reply from Claude to a test message shows that the provider setup works.